**Ownership check is inconclusive. Can I give it the benefit of the doubt?**

*Plugins API, failed upload, shared key. A version showed up at about the right time, but I can't prove it's mine. Assume yes?*

No. When you check whether an upload to Claude Platform's Plugins API was stored, uncertainty counts as "not yours". That applies if the version's `release_notes` is `null`, and if you cannot tell ownership for any other reason. It covers plugins as well as versions.

After Create a version, finding no version of yours means you send the upload again, accepting that the plugin may end up with two identical versions. After Create a plugin, a `409 plugin_name_taken` that points to a plugin that isn't yours is handled as an ordinary name conflict.